A data engineer named Priya has two logs she cannot line up. Her Claude Code hooks record which session they fired in, but the import script that Claude launches from the shell writes output with no such marker, so she matches entries by timestamp.

The missing link arrived in Claude Code 2.1.132 on May 6, 2026. That release added the `CLAUDE_CODE_SESSION_ID` environment variable to the environment of Bash tool subprocesses, meaning the commands Claude runs in the shell. Its value matches the `session_id` passed to hooks, so both logs can carry the same identifier. Priya adds a line to her script:

```bash
echo "$CLAUDE_CODE_SESSION_ID import started" >> import.log
```

She can then join the script's entries to the hook entries on that value.